# Design note: a cleanup job for Managed Agents resources

A cleanup job for Claude Managed Agents (beta) cannot call one removal method everywhere, because resources differ in whether they offer `delete`, `archive`, both or neither. The names below are the Python and TypeScript methods under `client.beta`.

**Both `delete` and `archive`.** Environments, sessions, vaults and memory stores each have the full set of `create`, `retrieve`, `update`, `list`, `delete` and `archive`. Credentials, reached at `vaults.credentials`, have those six as well, plus `mcp_oauth_validate`. Here the job has a real choice to make.

**Only `archive`.** Agents have no `delete`, so the job calls `agents.archive`. Archiving an agent is permanent: it turns read-only, new sessions cannot reference it, and nothing unarchives it. Session threads are similar in offering `sessions.threads.list`, `retrieve` and `archive` without a delete.

**Only `delete`.** Session resources are removed with `sessions.resources.delete`, and their remaining methods are `add`, `retrieve`, `update` and `list`. The memories inside a store are removed with `memory_stores.memories.delete`. Neither has `archive`.

**Neither.** Memory versions offer `memory_stores.memory_versions.list`, `retrieve` and `redact`.

The job can record these rules in a Python lookup table:

```python
REMOVAL = {
    "environments": ("delete", "archive"),
    "sessions": ("delete", "archive"),
    "vaults": ("delete", "archive"),
    "vaults.credentials": ("delete", "archive"),
    "memory_stores": ("delete", "archive"),
    "agents": ("archive",),
    "sessions.threads": ("archive",),
    "sessions.resources": ("delete",),
    "memory_stores.memories": ("delete",),
    "memory_stores.memory_versions": (),  # redact only
}
```

A Go version uses `Delete`, `Archive` and `Redact` on the matching `client.Beta` resources, such as `MemoryStores.MemoryVersions.Redact`.